**Salesforce is listed as included in Anthropic's sales plugin, so as a rep I can just sign in on my own and start, right?**

Not until an admin has acted. The Salesforce and Microsoft 365 connectors are both included in the sales plugin from Anthropic's knowledge-work-plugins repository, but both need setup at the organization level. An admin must enable the connector in Claude before people can sign in. For Salesforce, that setup also includes setting up your organization's Salesforce app. After the connection is made, nothing special remains: the plugin's skills use Salesforce and Microsoft 365 the same way as any other tool in their category.